When requests arrive in large volume, latency matters, and you can check each output, a somewhat lower score may be worth a much lower bill. In Anthropic's GPQA Diamond test, 85% accuracy instead of 91% came at roughly one tenth of Claude Sonnet 5.5's cost per correct answer and one twentieth of Claude Opus 5.5's, the two models that reached 91%. The model behind the cheaper result was Claude Haiku 5.5, running at `medium`, its default effort.